# Decision guide: comparing the token footprint of the computer use and browser use toolsets

Developers who could build an agent on either computer use or browser use in the Claude API often want to know what each one costs in tokens. Both follow standard tool use pricing. Each is declared as a toolset, a group of member tools that you can adjust with `configs`.

| | `computer_toolset_20260801` | `browser_toolset_20260801` |
| --- | --- | --- |
| Default members, rounded | about 4,500 input tokens | about 6,600 input tokens |
| On Claude Sonnet 5 | about 4,590 | about 6,670 |
| On other supported models | about 4,520 | about 6,610 |
| Adjustments | Disabling `zoom` removes about 410 | Enabling all four optional members adds about 880; disabling members lowers the count |

In both columns, the figure already includes the member tool definitions and the tool use system prompt.

**If declaration size is your main concern,** the computer toolset is roughly 2,100 tokens smaller with default members, and turning off `zoom` widens the gap.

**If the browser toolset fits the task,** disable the members that your agent does not need, and budget for any optional members that you enable.

**If you are comparing total cost,** the declaration is only one part. Screenshots and zoom images that come back in tool results are billed as image input under both toolsets. Other tool results returned to Claude consume tokens as well. With browser use, these include accessibility trees, page text, and console or network entries.

**If you need a firm number,** send each candidate configuration to the token counting endpoint for an advance estimate, then run a real request and read the exact count from `usage` in the response.